Sam is loading his company's Claude event history into a warehouse and has begun designing a separate table for every kind of event. After a dozen tables, he notices that he keeps typing the same columns.

Activity objects returned by Anthropic's Compliance API at `GET /v1/compliance/activities`, such as `IntegrationUserDisconnected`, `UserLoggedOut` and `MagicLinkLoginSucceeded`, share a set of common fields:

- `type`, the activity type, such as `user_logged_out`
- `actor`, required, one of several shapes including `APIActor`, `UserActor` and `UnauthenticatedUserActor`
- `id` and `created_at`, optional strings
- `organization_id` and `organization_uuid`, optional and nullable

One base table with these columns covers such activities, and type-specific fields like `mfa_method` or `mcp_server_id` can be stored alongside it. The optional columns should accept empty values, and the `actor` column has to hold more than one shape.